What a developer has in hand determines how a lasting link to a user's Claude account can be ended in the signing in with Claude beta. With the user's newest refresh token, the app calls `https://auth.claude.com/v1/oauth/revoke`. With the connection ID, the developer acts in the Claude Console. The user can also end the link personally on claude.ai. All three are permanent, and all three are ways to unlink a sign-in connection.